`inferenceGatewayAutoModeServerChecks` was at the center of a breaking change for third-party (3P) deployments in Claude Desktop v18.57950.1 (2026-12-08). The change applied to Auto mode in Code where Anthropic has ended its built-in check. If the key was `false`, or the provider's check couldn't pass the organization's gateway, Code asked people to approve risky actions or refused them. Avoiding this takes two steps in order: let the check pass the gateway, then remove the `false`.